A managing director has no chief of staff. Decisions made in meetings slip away untracked, and struggling initiatives surface too late. monday.com mapped a set of AI agents for the executive office under the name "Chief of Staff as a Service." The Operator Agent books meetings, preps briefings, converts decisions into tracked tasks, and monitors priorities. The Org Health Agent scans for revenue risks, cost leaks, and failing initiatives. The Strategy Consultant Agent identifies growth opportunities and generates action plans. For this director, lost decisions fall under the Operator Agent's job, and failing initiatives fall under the Org Health Agent's. The three agents are described in claude.com's August 2026 article on monday's agent-first rebuild.